**How to turn on compaction with the Anthropic Go SDK (beta)**

Compaction is a beta Claude API feature whose response can include a compaction block, a content block that carries a summary. These steps enable it in Go.

1. Call `client.Beta.Messages.New` with `anthropic.BetaMessageNewParams`. That struct has the `ContextManagement` field.
2. List `"compact-2026-01-12"` in `Betas`.
3. Put an edit with the `OfCompact20260112` variant into `ContextManagement.Edits`.
4. Append the response to the history with `resp.ToParam()`.

```go
params := anthropic.BetaMessageNewParams{
    Model:     "claude-opus-5-6",
    MaxTokens: 16000,
    Betas:     []anthropic.AnthropicBeta{"compact-2026-01-12"},
    ContextManagement: anthropic.BetaContextManagementConfigParam{
        Edits: []anthropic.BetaContextManagementConfigEditUnionParam{
            {OfCompact20260112: &anthropic.BetaCompact20260112EditParam{}},
        },
    },
    Messages: []anthropic.BetaMessageParam{ /* ... */ },
}

resp, err := client.Beta.Messages.New(ctx, params)
if err != nil {
    log.Fatal(err)
}

params.Messages = append(params.Messages, resp.ToParam())

for _, block := range resp.Content {
    if _, ok := block.AsAny().(anthropic.BetaCompactionBlock); ok {
        fmt.Println("compaction block")
    }
}
```

Step 4 relies on `ToParam()` because the SDK offers no `NewBetaAssistantMessage` function. The method converts the response into a value that the `Messages` slice accepts.

The closing loop finds compaction blocks by asserting the result of `block.AsAny()` to `anthropic.BetaCompactionBlock`. It discards the block's value and prints a fixed label on purpose. The summary can hold secrets, so it stays out of logs and off the screen.